**Q: I'm setting up computer use with the `computer_20251124` tool version on Claude's beta Messages API. What's the minimum I have to put in the tool definition?**

Four fields are required when you declare this version of the computer use tool (`BetaToolComputerUse20251124`) in a request to the beta Messages API, `POST /v1/messages`. Set `type` to `"computer_20251124"` and `name` to `"computer"`, then give the display's size in pixels as two numbers, `display_height_px` and `display_width_px`. Every other field on the definition is optional.

```json
{
  "type": "computer_20251124",
  "name": "computer",
  "display_height_px": 768,
  "display_width_px": 1024
}
```

The pixel values here are only an example, so replace them with the dimensions of your own display. The `type` and `name` strings are fixed and must match exactly.